The firewall's or proxy's log is the next place to look when `*.svc.ms` is already allowed and Claude still can't read Word or PowerPoint files through the local Microsoft 365 connector in Claude Desktop on 3P. The underlying cause is a block on the host that serves the file's PDF version. Find the blocked host in that log and allow it. If `egressProxyPacUrl` is set, also check the case where a pinned proxy fails.